**In my Claude Agent SDK script I just call `query(...)`, or open `async with ClaudeSDKClient(...)`, and read what comes back. How do I start a conversation once I'm on Claude Managed Agents?**

Both entry points become two steps in Claude Managed Agents (beta, header `managed-agents-2026-04-01`): create a session, then send and receive events on it. A session stores the conversation history on the server. In Python, with `agent` and `environment` already created:

```python
session = client.beta.sessions.create(
    agent={"type": "agent", "id": agent.id, "version": agent.version},
    environment_id=environment.id,
)
```

The HTTP form is `POST /v1/sessions`, and the CLI form is `ant beta:sessions create`. Your prompt then goes in as a `user.message` event through `client.beta.sessions.events.send(...)`, and the agent's text arrives as `agent.message` events that you read from `client.beta.sessions.events.stream(session.id)`.